`vault_ids`, `resources` and `async_tools` accompany the agent and environment IDs in the Python call that begins a conversational or Outcome run on Claude Managed Agents:

```python
sessions.create(
    agent=AGENT_ID,
    environment_id=ENV_ID,
    async_tools={"type": "enabled"},
    resources=[...],
    vault_ids=[...],
)
```

Both IDs are loaded from config or env. The event stream is opened next, ahead of the kickoff message. For live viewing, the session appears at `https://platform.claude.com/workspaces/default/agents/sessions/{session.id}`, with the workspace slug swapped in for `default`.